The briefing Claude Cowork wrote for Anil, a city planning official, had the right meetings but not his style, and he couldn't tell which details to double-check. He ended up rewriting the layout and rereading every line with equal suspicion.

Two habits improve a week-ahead draft in Claude Cowork. First, Anil drops an example he likes, such as an old briefing he wrote himself, into the working folder, and Claude matches its structure and voice. Second, he adds a line to his prompt:

```
flag anything you're not confident about
```

That tells him where to look first when he reviews the draft. The example addresses the shape and tone of the document, and the added line directs his review toward the parts Claude was unsure of.